When Anthropic's API has disabled an OpenTelemetry destination, turning it back on is done in the Console or through the API. Replacing it from Terraform also yields an enabled destination, but the order of operations matters: the existing destination is removed before its replacement is created, and a refusal of the replacement by the API leaves export stopped. This warning about `terraform apply -replace` appears in the Anthropic provider's docs for the `state` attribute of `anthropic_beta_telemetry_destination`.